An answer that names the meetings it was drawn from is what the listing for one Claude plugin promises when a user asks a question covering several meetings. A question such as "Where do things stand with Acme across all our calls?" is the kind the listing suggests. The plugin is Granola, which connects Claude to the AI notepad for meetings of the same name, and the claim about finding and citing answers comes from its Claude Marketplace page.